`.headers` on a raw or streaming response from `anthropic` Python SDK 1.x is an `httpx2.Headers`, `.url` is an `httpx2.URL`, and `.http_response` is an `httpx2.Response`. These types come from `httpx2`, the API-compatible fork that replaced `httpx` as the SDK's HTTP layer, and their attributes are unchanged. A lookup such as `raw.headers["request-id"]` stays as written. Only annotations and `isinstance` checks that name `httpx.Headers`, `httpx.URL` or `httpx.Response` move to the `httpx2` classes.